**PDF support on the Claude API: how billing works**

PDF support lets you send a PDF to Claude in a `document` content block of a Messages API request, and it is charged at standard API pricing. The format adds no fee of its own. What you pay follows from the file's token count, which has two drivers: the total amount of text extracted from the document, and how many pages it has.